**What a Claude Tag Bundle holds, what Terraform shows, and where changes are made**

Three views of a Claude Tag Bundle appear in the Anthropic Terraform provider's documentation for the `anthropic_beta_claude_tag_bundle` data source, and they do not cover the same ground.

*What the Bundle holds.* Connectors, Plugins, repositories, credentials and domains are the kinds of access a Bundle gathers under one name. Claude can use that set in a Slack channel or a Slack workspace.

*What the data source shows.* None of those five kinds of access appears among the read-only attributes. The data source returns six Strings that identify and describe the Bundle. `id` is its identifier, and `display_name` is its name, which is always set. `description` says what the Bundle is for and is null for a Bundle without one. `created_at` records when the Bundle was created, and `updated_at` records when it last changed. The sixth, `instructions`, differs from the descriptive fields because it is addressed to Claude: its text is added to the instructions of every session that can use the Bundle. A Bundle with no instructions returns null there.

*Where changes are made.* claude.ai and the API share some operations but not all of them.

| Operation | claude.ai | API |
|---|---|---|
| Create a Bundle | Yes | Yes |
| Edit a Bundle | Yes | Yes |
| Change its connectors | Yes | No |
| Delete the Bundle | Yes | No |

Connectors are thus part of what a Bundle grants, yet they are changed only in claude.ai.